Abandoned conversations were filling the Claude Code machines at Ingrid's research lab, so she set a hard 45-minute ceiling on every session. Now long data-migration sessions get bumped off halfway through the afternoon.

Ingrid picked the wrong flag for her Claude Code self-hosted environment (public beta on Team and Enterprise plans), where runners inside her network host cloud sessions. Her ceiling, `--kill-session-after-min`, is a backstop for runaway sessions. It belongs above the longest session she expects, such as `--kill-session-after-min 480` for 8 hours.

Freeing slots from conversations that go idle is the job of `--release-idle-session-min`, for example `--release-idle-session-min 30`. Ingrid should use that flag for the abandoned conversations and keep the higher kill limit too, because some sessions never count as idle, such as one whose turn waits on an MCP server's `elicitation/create` request. Sessions released by either flag lose unpushed work.